`TaskTracker` is a class that a Claude Agent SDK application defines itself to show live todo progress. It watches the assistant stream for `tool_use` blocks named `TaskCreate` and `TaskUpdate`, stores tasks in a map keyed by task ID, and rerenders a summary whenever a task changes. It depends on the Task tools, which Claude Code v2.1.268 and later provides by default only on Claude Opus 4.7, Claude Sonnet 4.6, Claude Haiku 4.5 and earlier models. Its TypeScript state looks like this:

```typescript
type Task = { subject: string; activeForm?: string; status: string };

class TaskTracker {
  private tasks = new Map<string, Task>();
  private pendingCreates = new Map<string, { subject: string; activeForm?: string }>();
}
```